**`request.arguments` in the MCP Kotlin SDK**

`request.arguments` holds the input values of a tool call inside a tool execution handler, the trailing lambda passed to `server.addTool` in the Model Context Protocol (MCP) Kotlin SDK (version 0.16.0). A string argument is read with `jsonPrimitive?.content`, and a numeric argument with `jsonPrimitive?.doubleOrNull`. Either chain can evaluate to null, so the handler has to check for missing values before using them.

```kotlin
// String
val state = request.arguments?.get("state")?.jsonPrimitive?.content

// Number
val latitude = request.arguments?.get("latitude")?.jsonPrimitive?.doubleOrNull
```